**When to add programs, deeper analysis or audience-specific reports**

Adding more programs, running more sophisticated analysis and producing reports for specific audiences are all later steps in visualizing program data with Claude. The signal that it is time for them is that keeping the first dashboard current no longer takes noticeable effort. Until then, the organization's job is to practice updating that one dashboard regularly. The habit that has to be established before any expansion is a quarterly routine of refreshing the dashboard Claude created.